Morning snow reports at a ski resort come from a C# program that calls Claude, and the developer is adding a second job: a long-running agent that clears old tool results out of its conversation. Which `using` line should each file carry?

In the Anthropic C# SDK, one question settles it: does the Claude API feature sit behind an `anthropic-beta` header? If not, import `Anthropic.Models.Messages` and call `client.Messages.Create`. If so, import `Anthropic.Models.Beta.Messages` and call `client.Beta.Messages.Create`.

The snow report is a plain request and takes the first pair. Clearing tool results is context editing, a beta feature, so the agent takes the second:

```csharp
// snow report file
using Anthropic.Models.Messages;        // client.Messages.Create

// agent file
using Anthropic.Models.Beta.Messages;   // client.Beta.Messages.Create
```

Both namespaces define a class named `MessageCreateParams`, so pick the one that matches the client path being called.